# Worked Example: Reviewing a Batch of Drafts with Brand Voice

Suppose a team has several drafts to review with the brand-voice-enforcement skill of Brand Voice, the Tribe AI plugin for Claude Cowork. Each draft needs a voice check and a tone setting.

## Voice check

The skill tells Claude to test each draft against every "We Are" attribute (what the brand is) and every "We Are Not" boundary (what it should never cross). A passage that crosses a boundary is revised, and a missing attribute is given a natural place. Since no piece needs every attribute, the 2-3 most relevant to the content type and audience take priority.

The plugin's own examples show this selection. A cold outreach email activates Confident, Direct and Approachable, with Medium formality, High energy and Low technical depth. An enterprise proposal activates Data-driven, Confident and Innovative, with High formality, Medium energy and High technical depth.

## Tone settings

The remaining drafts take their settings from the plugin's Tone-by-Context Matrix.

| Context | Formality | Energy | Technical depth | Principle |
|---|---|---|---|---|
| Discovery calls | Medium | Medium-High | Medium | "Ask more than tell" |
| Demo / presentation | Medium-High | High | High | "Show, don't just describe" |
| Follow-up email | Medium | Medium | Low-Medium | "Add new value each touch" |
| Social media | Low-Medium | High | Low | "Brevity and personality" |
| Customer success | Medium | Warm | Medium | "Empathy and competence" |
| Internal comms | Low | Medium | Varies | "Authentic, less polished" |

A demo script and a social post therefore share High energy but sit at opposite ends on technical depth.